**Why can't my closed-mode sandbox find the server by name?**

*I'm self-hosting Claude Managed Agents on Kubernetes and want sandboxes with no internet. How do they locate my server if lookups don't work?*

A sandbox with `egress.mode: closed` has no DNS at all, so you give it the server's IP address directly. Once the `cma-server` Helm chart is installed, print the Service's cluster IP:

```bash
kubectl -n cma-server get svc cma-server -o jsonpath='{.spec.clusterIP}'
```

Put that address in the `egress.closed.hosts` entry of `cma-values.yaml`, the values file for the sandboxes chart. Check one thing first: when your server values file contains `earlierNames: true`, the Service is called `cma-onprem`. In that case, use `cma-onprem` in the command above and in the `name` value of the hosts entry.